# Troubleshooting: common frustrations when scientists use AI

Each entry pairs a complaint with the explanation and remedy taught in AI Fluency for Scientists (beta), a Claude Academy course for life scientists.

**"I am not sure what I should give the AI."**
The missing step is planning. Before handing an AI your work, develop a plan for how you will collaborate with it and decide which data you feel comfortable sharing. "Lay the groundwork" ends with a set of rules for what you want to share.

**"The answers are generic."**
AIs tend to answer generically when they lack context about your work. Supply what the AI needs to know about your research, your methods and your goals, and make that context persist between sessions. "Give AI the context and goals it needs" shows how.

**"It only saves time while I am sitting there."**
This is a property of chat, where you direct every step. Working agentically is the alternative: you hand over a whole workflow and learn how to know whether the result can be trusted. "Learn to work agentically" leaves you with a tested skill that does part of your work as you would, along with an agent that reports weekly on your field.

**"A new model has impressive scores, and I cannot tell whether it helps me."**
Models are released frequently, and public scores reveal little about your particular tasks. Build a benchmark of your own, as in "Set benchmarks for the progress that matters to you". It shows within minutes whether the new model is better at your work.